Pressing `Esc` in a terminal to stop Claude Code's `/ship` between its commit and its push leaves the new commit in place. The cancellation prevents the push, but the commit stays. If you'd rather not keep that commit and still want your files, go to your shell and run `git reset HEAD~1`.